An identifier with the prefix `slch_` names a channel, or a parent channel, in the beta Anthropic Terraform provider's `anthropic_beta_claude_tag_slack_workspace` resource, which describes a Slack workspace connected to an organization. Within the `sources.reply_mode` group, two attributes hold such a value, and they share the name `slack_channel_id`. The channel's own identifier is found at `sources.reply_mode.slack_channel`, and the parent channel's is found at `sources.reply_mode.slack_parent_channel`. Both attributes are of type String and are read-only.